A systems administrator at a company that uses Vanta, the trust management platform, is used to researching each failed security check himself and working out the fix by trial and error. He wants to know whether the tool can hand him something closer to a finished answer.

Vanta uses Claude, through the Claude Platform, to automate compliance remediation instructions, meaning the directions for fixing whatever made a compliance test fail. Vanta's Claude case study says customers get precise, code-based solutions for security issues that previously required manual research and implementation. When a test fails, Claude analyzes the issue, determines the customer's cloud environment, and produces step-by-step instructions or code snippets for the customer to implement. The case study says this reduces the time between identifying a security and compliance issue and implementing a fix.